A spend limit object in the Claude API (beta) has type `spend_limit` and an ID of the form `spl_...`. It is a configured cap on metered spend for one scope and one period. Its `amount` is expressed in the minor unit of `currency`, which is the ISO 4217 code of the organization's billing currency, so "50000" in USD is $500.00. If `amount` is `null`, no numeric cap is configured at that scope; check the effective report (`GET /spend_limits/effective`) to learn whether a limit applies.